**First-turn connection wait and the Agent SDK init message**

The first-turn connection wait is the period Claude Code gives MCP (Model Context Protocol) servers to connect before the first turn of a Claude Agent SDK query. For servers passed in `options.mcpServers`, the `system` message with subtype `init` is emitted after this wait. As a result, such a server shows the status `"connected"` in that message if it connected within the wait. One whose connection deadline expired reports `"pending"` or `"failed"`, depending on timing.